A support lead named Ingrid is handling an angry enterprise customer, and the details include terms that only four colleagues have seen. She hesitates before asking Claude for a summary, picturing the answer appearing somewhere the wider support team could read it.

Asking inside the escalation group's private channel settles the worry. Claude Tag's replies in a private channel are visible only to that channel's members, so the summary reaches those four colleagues and Ingrid, and no one else. She can confirm this with a short trial of about 10 minutes: add Claude with `/invite @Claude` if it is not yet a member, ask `@Claude what can you access from this channel?`, and run the task. The trial has worked when the reply is visible only in that channel and uses only what that channel holds.